**`default_config.permission_policy` and the entries that override it**

`default_config.permission_policy` (Java, PHP: `defaultConfig.permissionPolicy`; C#, Go: `DefaultConfig.PermissionPolicy`) is the toolset-level policy in Claude Managed Agents on Amazon Bedrock (beta). It loses to the policy on a `configs` entry (C#, Go: `Configs`), the per-tool setting. To require a person's approval for the toolset's calls, set this value there and also on each entry that names some other policy:

```json
{"type": "always_ask"}
```

An entry left on another policy keeps overriding the toolset for its tool.